A `{ type: 'file' }` entry in `resources` causes Claude Managed Agents to make a session-scoped copy of the uploaded file when the session is created. The copy gets its own ID, and it is garbage-collected with the session. In the TypeScript SDK:

```ts
const session = await client.beta.sessions.create({
  /* ... */
  resources: [{ type: 'file', file_id: uploaded.id, mount_path: '/data.csv' }],
})
// session.resources[0].file_id !== uploaded.id
```

`uploaded.id` continues to identify the original upload.